Architects use a building-design agent on the Claude API that can run an energy simulation on a floor plan. The simulation is a custom tool, meaning one that the application itself executes, and it is slow. While it runs the conversation is frozen, although Claude could be checking window schedules or drafting the materials list.

Async tools fit this case. The application answers the slow custom tool's call right away instead of holding its reply until the simulation ends. With the call answered, Claude keeps working on other parts of the task while the tool is still running, so the simulation no longer stalls the whole agent.

This changes how the agent loop proceeds, so the developer runs the application's eval on the new version and compares both the time for the whole task and the quality of the finished design notes.